**Q: Claude Code Migration Kit, Step 3: what decides which files still need translating?**

The disk does. The translation queue is mechanical: it consists of every manifest entry that has no output file on disk yet, and `scripts/queue_runner.mjs` handles it. The manifest is the file `migration/manifest.tsv`, and it is produced earlier, as an output of Step 1 (Create the map and the rules). Prompt 01's closing action generates it with `scripts/make_manifest.py`, taking its order from the dependency map, the script-built artifact that orders the migration work. An entry therefore stays in the Step 3 queue for as long as its output file is missing.